Strong state tracking is how Claude's latest models, such as Claude 4.6 and later, handle long-horizon reasoning tasks, which are tasks that stretch over extended sessions. Claude keeps its orientation by focusing on incremental progress: it advances steadily on a few things at a time and does not attempt everything at once. The capability especially emerges across multiple context windows or task iterations, in which Claude works on a complex task, saves the state, and carries on in a fresh context window.